Most header overrides in a PHP stargazing-forecast service work fine. One doesn't: after the service moved to Workload Identity Federation for its Claude API credentials, a hand-set `Authorization` value stopped being the one in use.

The Anthropic PHP SDK sets request headers through the `extraHeaders` request option:

```php
use Anthropic\RequestOptions;

$message = $client->messages->create(
    maxTokens: 1024,
    messages: [['role' => 'user', 'content' => 'Summarize tonight\'s sky']],
    model: 'claude-opus-5-6',
    requestOptions: RequestOptions::with(extraHeaders: ['my-header' => 'value']),
);
```

A value given there replaces the header of the same name, even one the SDK sets by default. Some headers are exceptions to this rule. `Authorization` is one example: when the client's token comes from Workload Identity Federation or from a CLI sign-in, the SDK sets that header itself. The service can drop its `Authorization` override and keep the others.